**Two tools called `wait` in one request**

Imagine a request that declares your own `wait` tool next to the computer use toolset, which has a `wait` member too. A router keyed only on the tool's name can't tell them apart. Future toolset versions can also introduce new members, so name-only routing can break later. The desktop call is the one carrying `"toolset_name": "computer"`. For `computer_toolset_20260801` on the Claude API, route each `tool_use` block by `toolset_name` and `name` together.